**The three openings in `limited` networking**

`limited` is the preferred networking choice for a Claude Managed Agents environment, the sandbox config in which an agent's tools run. It allows only what the job needs, through three settings:

- `allow_package_managers: true` when the job installs packages.
- `allow_mcp_servers: true` when the agent declares MCP servers.
- `allowed_hosts` for named hosts, including sites that an enabled `web_search` or `web_fetch` must reach.

MCP server domains can go in `allowed_hosts` as an alternative to the second setting.